Lowering the token cost of a modernization workflow starts with locating its heaviest consumers and improving their efficiency. A related tactic is ordering checks so that compute-heavy verification waits until cheaper, easier checks succeed. The data for these decisions comes from the pilot, the first run on a small part of the codebase. Anthropic's September 2026 code modernization guide, which offers this advice, says much of the analysis can be done with Claude if it has both the pilot data and the workflow.